QuickBooks and Xero each have a mapping file in the month-end-prep skill of Anthropic's Small Business plugin. QuickBooks supplies the profit and loss statement (P&L) and the transaction list, as mapped in `quickbooks-reconcile.md`. Xero supplies the P&L, bills, invoices and the bank-transaction queue, as mapped in `xero-reconcile.md`. Either ledger can run the month-end close when it is the one connected.